**Background task cleanup in Claude Code**

Background tasks in Claude Code are cleaned up automatically when Claude Code exits. Backgrounding the session is different from exiting it: in that case the tasks keep running in the background session. On macOS and Linux, stopping a task also reaches processes that detached from the task's shell, such as those started under `setsid` or `timeout`. Those detached processes stop both when you stop the task from `/tasks`, the view of running shells and subagents, and when Claude Code stops it at exit.